**We run separate Idira SWA trust domains for staging and production under one tenant. I figured a single federation issuer in the Claude Console covers both. Correct?**

It doesn't. Every Idira Secure Workload Access (SWA) trust domain has an issuer URL and signing keys of its own, so Workload Identity Federation needs a separate federation issuer registered for each one. In your case that means two issuers, one with the staging trust domain's issuer URL and one with production's. To find each URL, request that trust domain from the Secrets Manager API, read `jwt.discovery_endpoints.oidc_discovery_url`, and strip `/.well-known/openid-configuration` from the end.